# Troubleshooting: Chromium, rootless Podman, and `unshare` in Claude Code's Bash sandbox

**Applies to:** Claude Code on Linux and WSL2 with Bash sandboxing on. Bash sandboxing runs Claude's shell commands in a sandbox that limits where they can write and which hosts they can reach.

**Symptom:** a program that creates user namespaces, such as Chromium or rootless Podman, fails when Claude runs it as a sandboxed command. Pressing `Ctrl+O` opens the transcript viewer, where the failed command's error can be read. The exact text matters, because the three errors below each have their own remedy.

**`No usable sandbox!` from Chromium.** Pass Chromium the `--no-sandbox` flag. The flag switches off the sandbox that Chromium applies to web content.

**`cannot clone: Operation not permitted` from Podman.** Put a pattern in the `sandbox.excludedCommands` list that covers only the Podman commands the work requires:

```json
{
  "sandbox": {
    "excludedCommands": ["podman build *"]
  }
}
```

A command that matches an excluded pattern can run unsandboxed, with the same reach into files and hosts that you have, so the pattern should stay as narrow as this one.

**`unshare: unshare failed: Operation not permitted`.** The setting that addresses this error is `sandbox.allowNestedUserNamespaces`. It carries a risk: it can let code escape the sandbox.

Each remedy gives something up. The Chromium flag removes Chromium's protection for web content, the Podman exclusion lets matching commands run with your own access, and the nested namespace setting can open a way out of the sandbox.